**Where does `networking` go in a credential body: top level or nested?**

*My script in a Claude Managed Agents sandbox reads `NOTION_API_KEY` from its environment. I'm drafting the vault credential and can't tell which fields nest where.*

`display_name` sits at the top level, and the rest goes inside `auth`. Set `auth.type` to `"environment_variable"`, put the variable name in `secret_name` and the real key in `secret_value`. Both `networking` (the hosts the key can be substituted for) and the optional `injection_location` (header or body) are their siblings.

```json
{
  "display_name": "Notion key",
  "auth": {
    "type": "environment_variable",
    "secret_name": "NOTION_API_KEY",
    "secret_value": "ntn_your-secret-here",
    "networking": { "type": "limited", "allowed_hosts": ["api.notion.com"] }
  }
}
```

Your script sees an opaque placeholder, which is swapped for the real key after the request leaves the sandbox. Self-hosted sandboxes don't support this credential type.